**`server_tool_use` block (Claude Messages API)**

`server_tool_use` is the content block type that records a server tool call in a Claude Messages API response. It has an `id` string, a `caller`, an `input` map and a `name`. The `name` takes one of seven values:

- `web_search`
- `web_fetch`
- `code_execution`
- `bash_code_execution`
- `text_editor_code_execution`
- `tool_search_tool_regex`
- `tool_search_tool_bm25`

The `caller` is a `DirectCaller`, `ServerToolCaller` or `ServerToolCaller20260120` object.